The Message Batches API works most cost-effectively with Claude's prompt caching when the 1-hour cache is written first and used afterward. The procedure is:

1. Gather a set of message requests that have a shared prefix.
2. Send a batch holding a single request with that prefix and a 1-hour cache block, which writes the prefix to the 1-hour cache.
3. Monitor the job, since monitoring is how you learn that it has completed.
4. Submit the rest of the requests as soon as it finishes.